**Claude's ClinicalTrials.gov connector: benchmarking primary endpoints**

Claude's ClinicalTrials.gov connector lets a user ask which endpoints are standard for a given disease area and trial phase, which helps benchmark endpoint selection for a new protocol. An endpoint is an outcome measure that a trial records. One sample prompt names both the phase and the condition:

"What are the most common primary endpoints used in Phase 3 diabetes trials?"

The connector's `analyze_endpoints` tool has an aggregate mode that identifies common endpoint patterns across multiple trials in a therapeutic area, alongside a single-trial mode that returns all endpoints for one NCT ID.